**I put my Anthropic key in and assumed that was all the ElevenLabs voice assistant notebook needs. What am I missing?**

One key is not enough. The Claude Cookbook's Python notebook "Low latency voice assistant with ElevenLabs" calls two services, so it requires both `ELEVENLABS_API_KEY` and `ANTHROPIC_API_KEY`. Copy `.env.example` to `.env` in the notebook's directory, then edit `.env` and enter your real keys. The notebook loads that file into environment variables with `load_dotenv()` from `dotenv` and reads each value with `os.getenv`:

```python
import os
from dotenv import load_dotenv

load_dotenv()
ELEVENLABS_API_KEY = os.getenv("ELEVENLABS_API_KEY")
ANTHROPIC_API_KEY = os.getenv("ANTHROPIC_API_KEY")
```

The notebook also asserts that neither value is `None`, so it stops with an error message if either key is absent.